**Q: We rolled out Claude Enterprise last quarter, and leadership keeps asking who's using it, whether adoption is growing, and what it costs. I'm new to this. Can I pull that programmatically?**

Yes, the Claude Enterprise Analytics API has endpoints for engagement, adoption, and cost data for Claude Enterprise organizations. Its reporting is organization-wide and spans Claude products such as chat, projects, and Claude Code. You get user activity, active-user summaries, project, skill, and connector usage, plus cost and usage reports.

Calls need an Analytics API key: an Enterprise Admin API key with the `read:analytics` scope. Your primary owner creates it in claude.ai under **Organization settings**, then **API**. A Console Admin API key will not work here. To view engagement and adoption without writing code, open the Analytics dashboard in claude.ai.